# Forum reply: "The agent runs arbitrary shell commands. Is my PAT exposed?"

> I'm passing a GitHub Personal Access Token to Claude Managed Agents so the agent can work in my repo. It has `bash`. What stops a script it writes from printing the token?

The token is not in the sandbox to be printed. You supply it as `authorization_token`, a required field of the `github_repository` session resource, and it stays on Anthropic's side. When the agent runs `git pull` or `git push`, or makes a GitHub REST call against the attached repository, the request goes out through a git proxy, and the proxy injects the token after the request has left the container. Nothing executing inside, including code the agent authored, can read it or send it elsewhere. The API does not give it back either: responses never echo the field.

Unreadable is different from unusable, though. The agent's pushes are authenticated with whatever the token allows, so choose its permission level deliberately. For fine-grained tokens:

- `Contents: Read` lets the session clone and nothing else.
- `Contents: Read and write` lets it push changes and create pull requests.

If you later want the token replaced, a running session accepts a new one. In TypeScript:

```ts
await client.beta.sessions.resources.update(resourceId, {
  session_id: session.id,
  authorization_token: newToken,
});
```

`resourceId` is the resource's `id`. Session creation returns it, and `resources.list()` returns it too if you did not save it. That call rotates the credential only. Repositories stay attached for the session's whole life, so pointing the agent at different repositories means creating a new session.